**When legal research comes back thin: the "No silent supplement" rule**

The launch-review skill belongs to the product-legal plugin in Anthropic's claude-for-legal GitHub repository. It checks a product launch category by category, and part of that work is researching the regulatory regimes that apply. The research goes through a configured legal research tool, which may be Westlaw, CourtListener, regulator sites or a firm platform.

Sometimes a query for a regime, an enforcement precedent or regulator guidance returns few results or none. A rule named "No silent supplement" covers that case. Claude is told to report what it found and stop, and it is told not to fill the gap from web search or model knowledge without asking first.

The report states how many results came back, names the tool, says which regime or topic looks thinly covered, and then offers four options:

1. Broaden the search query.
2. Try a different research tool.
3. Search the web, with results tagged `[web search — verify]` and checked against the issuing authority before anyone relies on them.
4. Flag the point as unverified and stop.

Whether to accept lower-confidence sources is a lawyer's decision under this skill.

The rule works together with source tagging, since every citation in the review must carry its origin. A citation retrieved by a tool keeps `[Westlaw]`, `[CourtListener]`, `[regulator site]` or the MCP tool name. One found on the web stays `[web search — verify]`, and one that the user supplied in the PRD (product requirements document) or seed materials stays `[user provided]`. Citations from model knowledge are split into `[settled]`, `[verify]` and `[verify-pinpoint]` instead of sharing one blanket "verify" tag. The skill says never to strip or collapse the tags, on the reasoning that "a reader who verifies everything verifies nothing."